**I've heard the Etsy profit plugin for Claude can suggest when to hold a sale, and not only crunch the numbers. Is that true?**

It is. The Sale & Profit Check for Etsy plugin in the Claude marketplace includes a skill called `choose-sale-dates`, which shows the next good moments for an Etsy sale. Black Friday and Mother's Day are two examples of such moments. The same skill also checks the profit for the discount percentage you plan to offer, so timing and earnings are covered together. It is intended for cases where a seller asks when to run a sale or wants a sale plan.